A completed deck, analysis or document can come back from a single request in Claude Enterprise, ready for the person who asked to review it. This happens when the request involves code or files, in which case Claude performs the entire task itself. Quick questions aren't handled that way and continue to receive quick replies. Both behaviors belong to unified Claude, in which chat and Cowork form one experience.